Raj reviews a busy pull request, number 1234, where new commits keep arriving. His team has a review skill in Claude Code, and he has been invoking it by hand every time he remembers to.

He can hand that repetition to `/loop`, the Claude Code bundled skill that re-runs a prompt while the session stays open. `/loop` accepts a skill as its prompt and runs that skill again on each iteration:

```text
/loop 20m /review-pr 1234
```

With this line, the `/review-pr` skill is re-run against pull request 1234 on a 20-minute schedule. One condition applies: a scheduled fire, meaning each automatic run of the loop, only runs skills that Claude is allowed to invoke on its own. Raj should confirm that his review skill is one Claude may invoke before relying on the loop.